**Decision guide: can your organization adopt Salesforce in Claude?**

A sales team that wants its Salesforce data and workflows available inside Claude can use Salesforce in Claude, a plugin made by Salesforce. The plugin is in beta and access is gated, so answer these questions before planning a rollout.

**Which Claude plan are you on?** Every paid plan qualifies for the beta.

**Which Salesforce edition do you have?** Beta eligibility depends on having access to the latest Sales Cloud enterprise edition. Check this early, since an organization without that access is not eligible no matter which Claude plan it pays for.

**Has Salesforce approved you?** Approval comes from Salesforce through its beta sign-up. The plugin is available only to organizations that Salesforce accepts.

**Who can make the request?** Admins on your Salesforce account do this, by filling out the request form through AgentExchange. The acceptance email that they receive links to a Salesforce help article, and they need to complete the setup instructions in it. If you administer Claude but not Salesforce, bring in your Salesforce admin first.

**Where will people use it?** The supported places are currently chat and Claude Cowork (web and desktop). A team that works in either one is covered.

An organization with a paid Claude plan, the right Sales Cloud edition and users in chat or Cowork should have its Salesforce admin submit the AgentExchange form as the next action.